`@Claude what can you access from this channel?` is the question that checks the result of attaching a Claude Tag bundle to a Slack channel. Ask it in a new thread in that channel. A bundle holds what Claude needs, such as credentials and domain entries, and it can be attached with the Claude Tag API, which is in beta for organizations on a Claude Enterprise plan.